Claude Sonnet and Claude Haiku base prices are stated per million tokens (MTok), input then output. Claude Sonnet 5.6, Sonnet 5.5 and Sonnet 5 cost $2 / $10. Sonnet 4.6, Sonnet 4.5 and Sonnet 4 cost $3 / $15, with 4.5 and 4 retired except on certain cloud platforms. Claude Haiku 5.5 is priced from $0.10 for input and from $0.50 for output, both starting figures, whereas Claude Haiku 4.5 costs $1 / $5.